**Q: Hi all, new here. My team would like to try Claude Mythos 5.2, but I can't work out how we're supposed to get it. Who do we ask?**

Access goes through verification. Anthropic runs verification programs, and Claude Mythos 5.2 is open only to organizations verified through them. To request access, your organization applies to the program that covers its use case. One example is the Cyber Verification Program, described at https://support.claude.com/articles/14604842. Start by identifying which program matches the work your team plans to do, then submit an application to that program. For planning purposes, Claude Mythos 5.2 is the same model as Claude Fable 5.2 and has identical specifications and prices.